Ten minutes after removing a departing engineer's access, an IT administrator named Farah sees that the engineer's AI client is still pulling data from the build system. She suspects the removal failed.

It may well have worked. Her company uses the Enterprise-Managed Authorization extension for the Model Context Protocol (MCP), and the build system is an MCP server. In this flow, a client gets an Identity Assertion JWT Authorization Grant (ID-JAG) from the identity provider (IdP) and trades it for an access token at the MCP Authorization Server. When an administrator revokes an employee's access, the IdP stops issuing ID-JAGs for that employee to any MCP client.

Access tokens already issued are the exception: they keep working until they expire or are revoked. To stop the calls before expiry, the engineer's existing access tokens have to be revoked as well.